A developer who wants to see which Managed Agents deployments exist sends a GET request to the path `/v1/deployments` on the Claude API. Results come back one page at a time, so a long list takes several requests. Managed Agents is a beta, and the example calls that Anthropic provides carry the header `anthropic-beta` with the value `managed-agents-2026-04-01`. This operation is named List Deployments.

```
GET /v1/deployments
anthropic-beta: managed-agents-2026-04-01
```